On a machine where the Docker daemon's socket is out of the workers' reach, an agent on self-hosted Claude Managed Agents under Docker Compose (a development stack) can reply while its tool call never completes. The workers have exited, so nothing polls the environment. Their log, shown by `docker compose logs sandbox`, holds an exit message pointing to the setting that fixes this. Give that setting the path of your daemon's socket in `.env` and run `docker compose up -d` again from the terminal reserved for Compose commands. The setting is `CMA_DOCKER_SOCKET`.